**When the SSH allowlist blocks a host in Claude Desktop**

An SSH remote session is refused if `sshHostAllowlist` on the device has no value, holds no entries, or omits either the target host or one of its jump hosts. Claude Desktop words this refusal in two ways. The connection test and the "Couldn't connect to" card say "Your organization's settings don't allow this connection". The dedicated card is titled "Your organization doesn't allow this SSH connection", and its details identify which condition caused the block.